**I uploaded a file to Claude with a one-day expiry, but now we need it for a week. How do I extend it?**

You can't extend it. In the Claude Files API, a file's expiry is set at upload, through `expiresInSeconds` on `$client->files->upload()` in the Anthropic PHP SDK, and it can't be changed later. That rules out shortening it as well.

To have the content available for a week, upload it again with `expiresInSeconds: 604800` and reference the ID returned by that upload in your messages. For future uploads, work out the lifetime you need beforehand. The allowed range is 3,600 seconds (1 hour) to 7,776,000 seconds (90 days), counted from the upload. Using `$client->files` without a beta header takes SDK 0.43.0 or later.